Allow domain entries and credentials are two ways that a Claude Tag Bundle opens a service to Claude, and authentication separates them. The allow domain entry, a rule that lets requests through to named hosts, suits services that need no credential, for example a status API. The credential suits services that need a key or password. Once a credential matches a request, that request needs no domain entry too. The Claude Tag API, which manages domain entries, is a beta for Claude Enterprise organizations only.